A value like `rbac_group_012rppKaSVsmTo6NqRDXQXNF` in a Claude API compliance response identifies a group. In the example output of List Compliance Groups, that tagged ID belongs to a group named "Engineering Team". Code that needs the identifier of any group listed by `GET /v1/compliance/groups` reads it as a string from the group object's `id` field.